**Choosing the Claude model for a skill in Claude Code**

A skill author who wants a particular Claude model used for an Agent Skill can say so in the skill's SKILL.md frontmatter. The line below makes that choice with the value `sonnet`:

```yaml
model: sonnet
```

The field that does this is called `model`. Setting it is optional, and it comes from Claude Code, which adds a few fields of its own to the core ones in the agent skills open standard.